Three things hold for every Messages request sent after an application has had Claude summarize a conversation: the summary comes before everything else, it appears once, and the beta header is still present. A dedicated message is optional. The summary can lead the content of the opening message under either role, `user` or `assistant`, or it can stand alone like this:

```json
{"role": "assistant", "content": [{"type": "compaction", "content": "...", "signature": "..."}]}
```

These rules govern the `compaction` block of on-demand compaction in the Claude API, and the required header value is `compact-2026-09-04`.